**Picking a participant shape in a Zoom immersive layout**

Removing a participant's background through AI segmentation takes the value `"person"`, available from v5.9.3. Full uncropped video with squared corners takes `"standard"` (v5.11.3+), which the Zoom plugin's Layers API reference in anthropics/knowledge-work-plugins calls the one exception to 30px rounded corners. A rounded rectangle is `"rectangle"`, from v5.11.0, and `"circle"`, `"square"` and `"verticalRectangle"` each need v5.11.3 or later. Together these six values form the Zoom Layers API type `ParticipantCutoutShape`, used for options such as this one:

```javascript
cutout: 'person'
```